Deep reasoning, complex analysis, multi-step coding and nuanced writing call for the strongest of Anthropic's three core model families. Choosing it means accepting slower responses and higher cost than either Claude Sonnet or Claude Haiku, the other two core families. That family is Claude Opus, currently Claude Opus 5 (`claude-opus-5` in the API's `model` parameter). Its lead in capability holds within the core three only, because the Claude Fable tier ranks above it.